# Pull request description: register customer buckets from our PHP admin tool

**Why.** Our organization on Claude Platform connects customer-held buckets for Enterprise Frontier Safeguards (EFS). The Claude Console's **Connect storage** dialog box has a checkbox, **Use this storage destination exclusively for one of your customers**. When it doesn't appear, the right move is to cancel and register the bucket with the Admin API. This change gives our Organization Admins that route.

**What it does.** The tool calls `POST /v1/organizations/external_storage` and passes the customer's user profile ID in `user_profile_id`. It refuses to send a request without one, because the profile can't be added later and other customers' data can end up in a bucket that lacks it.

**Spelling to check.** The PHP SDK writes this field as `userProfileID`. Java uses `userProfileId`, with a lowercase final letter, and C# and Go use `UserProfileID`. The provider settings, `provider_config` in the API, are `providerConfig` in PHP and Java and `ProviderConfig` in C# and Go.

**Two clouds, one request.** Amazon S3 and Google Cloud Storage registrations differ only in the provider settings. The tool sends the `aws` configuration for S3 and swaps in the `gcp` configuration for Cloud Storage.

**Credential.** Please look closely at the configuration change. The tool already holds a credential for customer onboarding calls, and that one is wrong here. Registration and activation come from the Admin API steps for customer-owned storage, so they use the credential that those steps describe for authenticating Amazon S3 or Cloud Storage requests.

**Before first use.** EFS is in beta, so we talk to our Anthropic account team before attaching any customer's bucket.